The numbers don't add up in a translation bureau's license tracker: it counts forty people in Claude Enterprise, but fewer places are free than the tracker predicts. Several freelancers were invited last week and never responded.

Those invitations explain the gap if the bureau's plan has a finite seat pool. On such plans, an invite with `pending` status holds a seat even though nobody has accepted it. The seat is freed when the invite is withdrawn or expires. On plans without a seat pool, invites consume nothing.

The tracker should therefore count `pending` invites alongside members when the plan has a pool. Through the Admin API, it can list invites with an Enterprise Admin API key that has `read:members`, and withdraw the stale ones with `write:members`. Letting them expire releases the seats as well.